Jumping to a definition, completing code, checking types, reporting diagnostics and showing documentation on hover are all forms of assistance available for Lua development in Claude Code. They come from the Lua Language Server, and the Claude marketplace plugin that brings that server into Claude Code is named Lua LSP.